**Our finance team cares about cash and exchange rates more than MRR. My understanding is that the ChartMogul plugin has tools for both. Can you confirm?**

Confirmed: both topics appear in the tool list of the ChartMogul plugin in the Claude marketplace, in addition to the tools for MRR (monthly recurring revenue). Cash flow has three tools, named `cash_flow`, `cash_flow_analytics` and `cash_flow_summary`. Currency has two, named `currency_fluctuation` and `currency_fluctuation_summary`. Each group includes a tool ending in `_summary`, while only the cash flow group has one ending in `_analytics`. Finance teams are also among the audiences that the listing says ChartMogul's MCP server is built for.